**`headers` and `headersHelper` on a plugin entry**

In a plugin entry of Claude Code's `marketplace.json`, `headers` and `headersHelper` apply only when the entry's `source` is of type `archive`. On any other type they do nothing, and `claude plugin validate` issues a Warning saying so. An `archive` entry that sets `headersHelper` faces two more checks. It must include the following setting, or validation gives the Error `Plugin "x" sets headersHelper but is not "strict": false`:

```json
"strict": false
```

It also receives a Warning if `source.sha256` holds no pin.